**A stray log line arrives after the outcome was reported**

Claude has been told that a translation batch completed, and the worker then emits one more line. The application discards it, because nothing may follow for that call. If the application later tidies `messages` and keeps the block with the outcome, it also keeps the original call and the first result that marked it as running. On the Claude API, the block that ends an async tool call in this way is its final result.